**SSH clones and GitHub GraphQL calls failing in a self-hosted session**

When a Claude Code session on a self-hosted runner can't use git over SSH or call GitHub's GraphQL API, check whether its traffic goes through a proxy in your network that checks requests with Anthropic. Both are known limits of the self-hosted Agent Proxy, which is in public beta: neither works through it. The remaining forms of git and GitHub access have to be set up before sessions behind the proxy can use them.